**When `app.downloadFile` throws instead of returning**

*I already handle `isError` in my MCP App's export code. Is that every failure path?*

It isn't. A result with `isError: true` covers four cases: Claude refused the request, the user canceled, Claude closed the **Download file** dialog, or Claude couldn't start the download. For failures outside those cases, the promise from `app.downloadFile` rejects and you receive no result. Catch the error, then read its message and its `code` to find the cause. In TypeScript, with `app` as your connected `App` from `@modelcontextprotocol/ext-apps`:

```ts
try {
  const { isError } = await app.downloadFile({
    contents: [
      {
        type: "resource",
        resource: {
          uri: "file:///report.csv",
          mimeType: "text/csv",
          text: "item,quantity\nmilk,2\n"
        }
      }
    ]
  });
} catch (error) {
  // Read the error's message and code
}
```

Messages to look for include `Invalid params for ui/download-file`, `Request timed out`, and `Method not found` (code `-32601`).